What should happen if one helper out of ninety breaks down while a sports club federation's tool is reviewing sponsorship contracts? The developer wants the other eighty-nine results delivered, and wants staff to see plainly which contract still needs attention.

Claude Managed Agents (beta) handles this through the system prompt. With dynamic workflows enabled, the agent writes the workflow for each run, a job divided among many agents, from what that prompt says. Failure handling is therefore something to state in words. A suitable line is:

```text
One agent failing must not fail the run. List a contract whose agent failed as not covered.
```

The first sentence asks for a workflow that carries on past a single failure. The second asks that the gap appear in the findings. For another domain, the developer swaps "contract" for whatever item the run processes, such as an invoice or a file.